`session.status_idle` is a Claude Managed Agents event that cannot be treated as "done" without reading its stop reason. When `$event->stopReason->type` is `requires_action`, the session is waiting on the client, for example for a tool confirmation, and the PHP loop has to continue streaming. Code on the SDK's beta sessions API that breaks on the event type alone stops listening in the middle of the work.

```php
// Wrong: leaves while the session waits on you
if ($event->type === 'session.status_idle') {
    break;
}

// Right
if ($event->type === 'session.status_idle' && $event->stopReason->type !== 'requires_action') {
    break;
}
```